Pricing for Claude Sonnet 5.5 on the Claude Platform matches Claude Sonnet 5 on every item except cache reads, the tokens that prompt caching serves from previously cached context. Those cost half as much on Sonnet 5.5. Two cache-read prices appear in Anthropic's SWE-bench Pro caching calculations for Sonnet 5.5: $0.10 USD per million tokens, and the launch price of $0.20 USD per million tokens. Neither figure applies to all Claude models, since cache-read prices differ by model.